**With a `SessionStore` attached, does the Claude Agent SDK still write transcripts locally?**

*I've run stateful services for years and want to know where the authoritative copy lives.*

Yes, it still writes locally. A `SessionStore`, the adapter that sends transcripts to durable storage, is a mirror and does not replace the disk. The `claude` CLI subprocess writes to local disk first, and the SDK then forwards a copy of each batch to the store.

What remains afterward depends on how the run began. A fresh session's local transcript outlives the run, although it is still lost if the container restarts, scales down, or moves nodes. A run resumed from the store deletes its local copy at the end, which leaves the store holding the only durable copy.